To choose between models and route work among them on the basis of data, an enterprise needs robust evaluation systems, and Charlie Flanagan thinks every enterprise should invest in them. His own firm did so years before his September 2026 interview with Anthropic. In place of general benchmarks or one-off demonstrations, it runs new models through thousands of real financial tasks whose outcomes can be verified, spanning equities, macro and commodities. Flanagan is Chief AI Officer of Balyasny Asset Management.